**Small queries to our MCP export tool work, but "export everything" gives the agent an error. Self-hosted Claude Managed Agents. Where should I look?**

Measure the size of the export response first. A self-hosted Claude Managed Agents server refuses any response from a Model Context Protocol (MCP) server that is over 8 MiB, and when it does, the model reads an error where the tool's result would have been. A pattern in which narrow requests succeed and the broad one fails fits that limit well.

Size is one possible cause, so confirm it before you rule out others. If the full export does exceed 8 MiB, have the tool return less per call. Even a response under the limit can be shortened, and the model might read only part of a long result.